A legal operations specialist, Dana, is working out which part of a plugin to examine when a draft lands in an unexpected place, and which part judges whether looking across clients is acceptable. In the privacy-legal plugin of Anthropic's claude-for-legal repository, the matter-workspace skill does neither job.

It does not auto-route outputs. The substantive skill, meaning the one doing the legal work, decides where to write. Matter-workspace only tells that skill which folder is active, not what to put in it. For a misplaced draft, Dana would look at the substantive skill and at the `Active matter:` line in the practice-level CLAUDE.md.

It also does not decide whether cross-matter access, which is reading files across matter folders, is appropriate. It reads the `Cross-matter context` flag in the practice-level CLAUDE.md and obeys it.